**Q: Skill, agent, hook, MCP, settings: how do I tell which one my Claude Code plugin needs?**

The `/plugin-dev:create-plugin` command in Anthropic's plugin-dev toolkit matches each kind of need to a component type during planning. Skills cover specialized knowledge or user-initiated actions such as deploy, configure and analyze. Agents handle autonomous tasks like validation, generation and analysis. Hooks provide event-driven automation, for instance validation or notifications. MCP (Model Context Protocol) is for integrating external services such as databases and APIs. Settings hold user configuration in `.local.md` files. A plugin that talks to a database and offers a deploy action would therefore plan for MCP and a skill.